**I put skills in `packages/api/.claude/skills` of our monorepo and expected the Claude Managed Agents session to find them. Where should they live, and when are they read?**

Move them to the top level. When the Managed Agents beta mounts a GitHub repository into a session, it loads the skills stored in the repository's root `.claude/skills` directory, and that root location is the one to use. Timing matters as well. Skill discovery happens once for each session, based on the repository state that was checked out when the session started. Changes made to that directory while a session is running aren't discovered by that session. If the `github_repository` resource uses `checkout` to select a branch or commit, make sure that the skills exist in that version of the repository.